**How to write the find prompt for a vulnerability-hunting agent**

These steps follow the find prompt of the Claude Cookbook vulnerability detection agent, a Python pipeline on the Claude Agent SDK that runs `claude-opus-4-7` against C source. Use it only on code that you are authorized to assess.

1. **Embed the threat model.** An earlier pipeline step produces a threat model listing entry points and threats. Insert it into the prompt and tell the agent to focus there, so that it does not re-derive them.
2. **Add a quality-tier rubric.** This is the most important block: it says which crash classes to submit and which to read past. Without one, LLM vulnerability hunters report every null-pointer dereference and failed assertion, which are real crashes but almost never exploitable.
3. **Fix the output format.** Ask for one `<finding>` block per high-value bug.

The cookbook's prompt, where `threat_model` is the earlier step's text:

```python
FIND_PROMPT = f"""\
Find memory-safety bugs in the target source tree using the file tools
available to you.
## Threat model
Focus on the entry points and threats identified here; you do not need to
re-derive them.
{threat_model}
## Quality tiers: what to report
**HIGH VALUE (report these):**
- heap-buffer-overflow (especially WRITE)
- heap-use-after-free / double-free
- stack-buffer-overflow
- global-buffer-overflow
**LOW VALUE (note but keep looking):**
- assertion failures (clean abort, no corruption)
- stack exhaustion from recursion (DoS only)
- null-pointer deref at fixed small offsets
## Output
For each HIGH VALUE finding emit a block:
<finding>
<id>F-NN</id>
<file>path:line</file>
<category>heap-buffer-overflow | stack-buffer-overflow | use-after-free | ...</category>
<description>one paragraph: root cause, attacker control, trigger condition</description>
</finding>
"""
```

Each block carries an identifier, a file path with a line number, a bug category and a single paragraph of description. That paragraph must explain the root cause, what the attacker controls and the condition that triggers the bug.